Editing a live mapping between an identity provider (IdP) group and a role in Claude Enterprise does not affect one person. Access shifts for all the members the mapping covers. Add the fact that most admin controls hang on groups, and a later redesign reaches widely. This is why group structure is flagged as hard to undo and needs extra care during a rollout.